Clicking, typing and scrolling fill nearly every step of an agent that enters supplier invoices into an old desktop application through computer use. The order of operations decides whether a run succeeds, so the team pays for its strongest model on every click.

The advisor tool on Claude Platform, in beta under the header `advisor-tool-2026-03-01`, suits this shape of work: long-horizon agentic jobs such as computer use, coding agents and multistep research pipelines, where most turns are mechanical but an excellent plan is crucial. A faster, cheaper executor model does the steps and consults a higher-intelligence advisor model for the plan. Quality comes close to running the advisor alone, while the bulk of tokens are generated at the executor's rates.

To try it, the team adds a tool of type `advisor_20260301` to its Messages API `tools`. The benefit shrinks as the executor's capability approaches the advisor's, and results depend on the task.